**Fixing a missing `CMA_PG_USER` in a Compose upgrade**

`keep-names.sh` fixes a missing `CMA_PG_USER` in a Docker Compose upgrade of self-hosted Claude Managed Agents by recording database and volume names in `.env`. It reads the old containers, so start them from the old Compose directory first. Replace `<new-directory>` with the new Compose directory's full path:

```bash
docker compose up -d
sh "<new-directory>/keep-names.sh" && cp .env "<new-directory>/"
```

Redo your edits for the new release in each overwritten file. From the old directory, continue with starting the new release, which stops the old stack first.